# Listing Message Batches in the Claude API

The Claude API exposes the Message Batches of a Workspace through the List Message Batches endpoint, `GET /v1/messages/batches`. The call covers all batches within the Workspace and orders them by creation time, with the most recently created batch at the top.

Results arrive in pages. The optional `limit` query parameter sets how many items one page holds. Without it, a page holds 20 items, and any value from `1` to `1000` is accepted.

## The response envelope

Four top-level fields make up the response:

| Field | Type | Content |
|---|---|---|
| `data` | array of `MessageBatch` | The batches on this page |
| `first_id` | string or null | The first ID in `data` |
| `last_id` | string or null | The last ID in `data` |
| `has_more` | boolean | Whether more results exist in the requested page direction |

Because `first_id` and `last_id` can be null, client code should allow for a missing value.

## What a listed batch looks like

In Anthropic's example response, each entry in `data` has the `type` `"message_batch"` and an `id` that starts with `msgbatch_`. It also carries a `processing_status` (shown as `"in_progress"`), a `results_url`, and five timestamps: `created_at`, `expires_at`, `ended_at`, `cancel_initiated_at` and `archived_at`.

The same example includes a `request_counts` object that tallies the batch's requests by state:

```json
"request_counts": {
  "canceled": 10,
  "errored": 30,
  "expired": 10,
  "processing": 100,
  "succeeded": 50
}
```

These five counters report how many requests were canceled, errored, expired, are processing, or succeeded.